Every night a job-search site collects tens of thousands of new listings and needs the salary range, city and job title pulled out of each one. The developer's hand-written patterns miss half the formats, and running a top-tier model on every listing would be slow and costly.

On the Claude API, Claude Haiku 5.5 fits this job. It is the current Haiku model and the successor to Claude Haiku 4.5, and it is the fast, low-cost option for high-volume, latency-sensitive work. Extraction, meaning pulling specific fields out of text, is one of the tasks it is meant for, alongside classification, routing and sub-agent tasks (smaller jobs handed off by a main agent).

The developer sends each listing to Claude Haiku 5.5 with a prompt naming the fields to return. When someone simply asks for "Haiku" without a version, Claude Haiku 5.5 is the default choice.